Each eval run for a multi-step travel-booking agent is costly, and the developer has three Claude model tiers and four effort levels to consider. Testing all of them means twelve runs, which the budget will not cover.

A staircase walk cuts the count. Lay the options out with tiers as rows, strongest on top, and effort notches as columns from low to high. Fix a quality floor in advance. Cells that clear it form an upper-right region. A monotone walk from the top-left corner traces that region's boundary in roughly (tiers + effort notches) cells instead of (tiers × effort notches).

For the travel agent that is roughly seven cells in place of twelve. The skipped cells are the expensive corner of the grid, while the cheapest acceptable cell lies near the boundary the walk follows.